Picking a model for an agent that must revise its work against a rubric starts with checking support. Haiku offers `claude-haiku-5-5` and `claude-haiku-4-5-20251001`. Sonnet offers `claude-sonnet-5-6`, `claude-sonnet-5-5`, `claude-sonnet-5` and `claude-sonnet-4-6`. Opus has the longest list: `claude-opus-5-6`, `claude-opus-5-5`, `claude-opus-5`, `claude-opus-4-8`, `claude-opus-4-7`, `claude-opus-4-6` and `claude-opus-4-5-20251101`. Mythos covers `claude-mythos-5-2`, `claude-mythos-5-1`, `claude-mythos-5` and `claude-mythos-preview`, and Fable covers `claude-fable-5-2`, `claude-fable-5-1` and `claude-fable-5`. All of these are supported for outcomes, a beta feature of Claude Managed Agents.